**A once-a-day check sets the pace of storage alerts**

Anthropic checks customer-owned storage buckets once a day, and the storage events of Claude API organization webhooks (beta) start only from that check. A change in a bucket can therefore go a day or more without an event. Measured from the check itself, the delays are short: usually about 15 minutes for a failure notice, and usually minutes for the recovery notice after the next passing check. A bucket that fails several days running isn't announced again by each check. These notices are `external_storage.failed` and `external_storage.recovered`.